Test coverage that met medical device standards with less manual effort is an outcome that Anthropic's case study attributes to Claude Code at Medgate, a European telemedicine company. The reported gains were 70% for refactoring tests, 50% for API testing and 30% for UI testing, and test cases were written 80% faster. The study adds that refactoring cycles now finish in hours where they previously needed days.